**Q: I assume the data people at Pacific Community Ventures still check every tag Claude puts on their survey responses by hand. Is that right?**

Not anymore. AIKKA is the smartphone voice survey tool built by Pacific Community Ventures (PCV), a community lender, and it runs on Claude Opus, which tags transcribed answers for sentiment, emotion and theme. In AIKKA's early days, PCV's data scientist did review nearly everything by hand. According to Anthropic's case study, confidence in Claude's tagging grew enough over the year before the study was written that the team moved to spot checks. Humans still review the output, but they no longer go through each response, and the time saved has freed the team for the analysis itself.